Amara, a data analyst at a publishing house, uses Claude to turn editors' questions into SQL. One-table lookups are easy. Now editors ask things that need a join, a filter and a sort all at once, and her prompt still asks for nothing but the final query.

Chain-of-thought prompting suits these questions. It encourages Claude to break a complex problem into steps. According to the Claude Cookbook guide "Text to SQL with Claude" (September 23, 2024), it can help with more complex queries that require multiple operations or careful consideration of the database schema.

To apply it, Amara replaces her SQL-only instruction with the guide's two closing lines:

```
Within <thought_process> tags, explain your thought process for creating the SQL query.
Then, within <sql> tags, provide your output SQL query.
```

She also adds examples that show numbered reasoning steps before each SQL answer.